**Prompt review: asking Claude for a regression canvas on Claude.ai**

A student wants an interactive scatter plot in a Claude.ai chat, where they can move points and see the regression line react. Their first draft reads:

```text
Explain linear regression and outliers.
```

*Comment 1: the verb.* A plain "explain" tends to produce a pre-loaded demonstration that the student watches. Claude treats verbs of interaction, such as "mess with," "watch what happens," and "feel why," as a signal to build a blank canvas that the student fills in and manipulates.

*Comment 2: no attachment needed.* The student asked whether to upload a data file first. This task requires no files or uploads, because the wording of the prompt does the work.

*Suggested revision:*

```text
I'm learning linear regression and I can do the formula but I don't get it. Can you give me something where I can mess with the data points myself and watch what happens to the line? I want to actually feel why one weird point can throw the whole thing off. Can you help me visualize?
```

This version names the topic, states the gap (the formula is doable but not understood), asks to handle the points directly, and says what the student wants to feel.

*Comment 3: the first result is adjustable.* The visual that streams in may be close but incomplete. It might lack a second variable, need to be simpler, or skip a toggle for some concept. The student should say what is missing, and Claude redraws the visual.